# Code review: a history prune in a Claude Opus 5.5 agent (Python)

This change to an issue-triage agent runs between tasks, before the next Claude API request. The `history` records are the application's own format, later converted into conversation turns.

```python
def tidy(history):
    kept = []
    for record in history:
        if record.kind == "assistant_thinking":
            continue
        if record.kind == "search_result" and len(record.text) > 2000:
            record.text = record.text.splitlines()[0]
        kept.append(record)
    return kept
```

**Where the idea comes from.** Anthropic measured a similar prune, which replaced each search result of over 2,000 characters with a one-line extract at task boundaries. It saved 39% on a long triage run, against 32% for compaction, while context editing made no difference. On the 20-issue run, which the long run exceeded 2.6 times in tokens, the levers saved little or nothing and context editing added 73%. All of those figures come from an earlier model without preserved thinking.

**Blocking: the search result rewrite.** Claude Opus 5.5 has preserved thinking, as do Claude Haiku 5.5, Claude Sonnet 5.5 and Claude Fable 5.2. On these models, an application edit to an earlier turn, a tool result included, invalidates the thinking blocks that already follow it. The request can come back with a 400 error. Replace the prune with server-side compaction, which is not counted as rewriting a tool result. The same holds for server-side context editing.

**Blocking: the dropped thinking.** The `continue` discards thinking blocks. Assistant turns should go back exactly as received, since removing their thinking can fail the request or raise output token use.

**Follow-up for the compaction version.** Turns retained after a compaction's summary have separate rules for when their thinking is sent back and when it is removed, and a request can still fail. Check those rules before merging.